# How to ask Claude your first Microsoft 365 question

The Microsoft 365 connector gives Claude access to Outlook and OneDrive, plus SharePoint and Teams if you use a work or school account. It is available on every Claude plan. These steps assume your Microsoft account is already connected.

1. Open a conversation and select **+** at the lower left of the message box.
2. Look for **Microsoft 365** under **Connectors** or **Plugins** and turn it on.
3. Type a question that needs Microsoft 365 data, or ask for an action such as sending an email or updating a file. Claude detects which tools the request needs and uses them.

A read request makes a good first test, for example "Summarize email conversations about the product launch." Once connected, Claude searches and reads without asking by default.

Check two requirements before trying other requests:

- **Account type.** "Find the Q4 strategic planning document in SharePoint" needs a work or school account, and so does any question about discussions in Teams.
- **Write actions.** These are the connector's abilities to change things. Drafting an email reply or scheduling a 30-minute sync requires them. If you lack them, reading and searching still work.

For questions about files, Claude reads Word, Excel, and PowerPoint documents (the older `.doc`, `.xls`, and `.ppt` formats included), PDFs, and plain text such as `.txt`, `.csv`, and `.json`. It finds them in OneDrive and, for work or school accounts, in SharePoint.

Before your first request that changes something, decide whether you want to approve each change. In some settings, such as **Auto**, Claude can send mail and change files without asking first. To keep approval in your hands, review **Permission mode**, the connector's **Tool permissions**, and the approval mode of each scheduled task.